One caller seems to be running a recipe-search server far harder than anyone else, and the hobbyist cook who hosts it wants to cap that single person. His server asks for no login, so he goes looking for some user ID in the incoming requests and finds none.

None exists to be found. The abuse-protection reference of the `build-mcp-app` skill, in Anthropic's `mcp-server-dev` plugin, explains that an authless hosted MCP server gets no per-user identity, for two reasons. Authless mode carries no token, and the stateless transport gives no session ID.

What remains is the IP address. It distinguishes users of direct-connect hosts such as Claude Desktop and Claude Code, but it does not distinguish claude.ai web users, whose traffic is proxied through Anthropic's egress. If he truly needs per-user limits, the reference treats that as the trigger to add OAuth.